A developer on a meal-delivery support bot wraps each Claude API call in her own Go loop that tries three times. During a brief outage, she counts far more outgoing requests than the three she expected.

The Anthropic Go SDK was already retrying inside her loop. By default, it retries certain errors up to two times, which makes three attempts in all for one method call. Her three iterations could therefore each trigger three attempts.

For `client.Messages.New()`, she can remove her loop and rely on the built-in behavior, or keep her own logic and switch the SDK's retries off:

```go
client := anthropic.NewClient(option.WithMaxRetries(0))
```

The retry rules aren't the same for every method. Some create methods, such as `client.Beta.Agents.New()`, are retried in fewer cases to avoid making duplicate resources.